**Q:** New to eval-driven cost work on Claude apps. A reviewer asked for my "falsifier" before I start cleaning up the prompt. What are they asking me to write?

**A:** They want a statement, recorded before the cleanup round runs, of the result that would prove the prompt isn't your cost lever. Name a specific cost bar and commit to this: if the cleaned prompt does not come in under that bar, the prompt lever is exhausted for this app, and you will say so. The benefit shows up when cleanup fails to win. You close the lever with a recorded finding, where otherwise a flat result tends to invite one more round of edits against the same dead end.